# Decision Guide: Which Call Fits the Situation in the Zoom Contact Center Android SDK

These answers come from the Android SDK lifecycle guide in the partner-built Zoom plugin for Claude, found in Anthropic's knowledge-work-plugins GitHub repository. Each one matches a situation in a Zoom Contact Center app to the step the guide gives for it.

**The app is about to show a video channel. Does it call `login()`?**
For video, login is typically internal. The listed steps are to configure preview and auto-join options as needed and then call `fetchUI()`, the call that launches the channel.

**The app offers a scheduled callback. Which identifier does it use?**
Initialization uses an `apiKey`. Once that is done, `fetchUI()` launches the channel.

**The channel should be chosen from a campaign. What changes?**
This case is campaign mode. Campaigns are requested with the campaign API key, a channel is selected from the campaign metadata, and the service is initialized again with a campaign-mode item.

**Another channel service conflicts with the one being switched to. What happens first?**
In campaign mode, the conflicting services should be released or ended before the switch.

**An engagement has to end. Which call applies?**
The guide names `endChat` and `endVideo` for ending an engagement when that is needed.

**The app needs callbacks to stop. What does it call?**
It calls `logoff()`.

**The code is in a teardown path such as `onDestroy`. What belongs there?**
The service is released with `releaseZoomCCService(key)`.